# Troubleshooting: surprises after upgrading the Anthropic PHP SDK past 1.18.0 and 1.21.0

**Symptom: a test that expected `fromArray()` to throw now gets an object back.**
Check whether the test puts a `#[Constrained]` attribute with invalid arguments on a property of a `StructuredOutputModel`. Since version 1.21.0 (2026-12-14) of `anthropic-sdk-php`, such an attribute no longer made `fromArray()` throw when the property's value was not an array. Move the assertion to the step that builds the schema from the class, which still threw.

**Symptom: autoloader logs no longer show lookups for `string` during `fromArray()`.**
This is the intended result of the same 1.21.0 performance change. The method used to resolve a class for each property that carried a value, which sent built-in type names to the autoloaders. It was narrowed to resolve a class only for array values.

**Symptom: code that reads beta user profiles cannot find `external_id`.**
Version 1.18.0 (2026-12-07) removed three fields from the beta user profiles resource. Replace them as follows:

| Removed | Replacement |
|---|---|
| `trust_grants` (and its type) | `programs` |
| `external_id` | `external_user_details.reference_id` |
| `external_user_onboarded_at` | `external_user_details.onboarded_at` |

**Symptom: user profile responses do not match the SDK's types.**
Look for a beta value left over from earlier code. As of 1.18.0, sending `user-profiles-2026-08-18` or `user-profiles-2026-09-04` to the beta user profiles resource returned that older format, and the SDK's types did not describe it. Drop the old value so the response has the shape the types expect.